Kwame trains vision models on a rack server that he reaches only over SSH. The machine has no display and no browser, and his company requires sign-in to its Claude apps gateway before Claude Code will work. He is thinking about copying credential files over from his laptop.

He doesn't need to. Claude apps gateway sign-in uses a device flow, which separates the CLI that polls for approval from the browser where the developer approves. The two can be on different machines.

Kwame connects to the server over SSH, starts Claude Code there and runs `/login`. He then opens the verification link in the browser on his laptop and approves the sign-in through the company's identity provider. The CLI polling on the remote machine completes the sign-in from there.